A support tools team has approved three remote MCP servers and keeps finding other ones in repository settings. Their administrator has been deleting those entries by hand during code review. **Allowed plugin MCP servers**, on the **Connectors** page under **Organization settings > Desktop 3P** in the Enterprise Admin Console, replaces that chore. With this field filled in, Claude Code in the terminal connects only to remote MCP servers whose URL matches an entry. Built-in servers and the computer's managed servers are the exceptions. Claude Code also ignores the servers in developers' and projects' settings, so the team should expect those to drop out. One more side effect matters if **Allow local MCP servers** is off: Claude Code then ignores the `allowedMcpServers` list in the JSON on the **Claude Code** page, and a local server listed there doesn't start.